An older flight-status API accepts its key as a field in the posted JSON, and the developer of an airport-pickup app hopes to keep that habit while hiding the key from his agent. He runs self-hosted Claude Managed Agents with the egress gateway, the proxy that replaces a sandbox's placeholder with the real secret of an environment variable credential.

The gateway can't fill in a body field. It writes a value only into a request header, never into a URL or a body. The server's rule for credentials matches: `injection_location` is required, and in JSON it must be exactly this:

```json
{"header": true}
```

Omitting the field or sending another value gets a `400` error that names it. The approach works for his app only if the flight API also takes the key in a header, which by default means `Authorization`.